**Agents and sessions in Claude Managed Agents: what depends on what (Ruby SDK)**

Claude Managed Agents separates the agent from the session. The agent is a stored object that holds configuration: in the Ruby SDK, `model`, `system_` and `tools` are all set on it. A session is a run that points at an agent. That pointer fixes the order of operations, because a session can only be started against an agent that already exists. The first call is therefore `client.beta.agents.create()`, and `client.beta.sessions.create` follows it.

Agents persist after creation. An application creates one a single time, keeps the ID that comes back, and supplies that ID to each later session. In production, creation is a setup task, and the code that handles requests should contain no `agents.create` call.

The session's `agent` parameter can name the agent in two ways. The short form is the ID alone:

```ruby
agent: agent.id
```

The typed hash form carries a type, the ID and a version:

```ruby
agent: {type: "agent", id: agent.id, version: agent.version}
```

One run occasionally needs a different model, system prompt or tool set from what the agent defines. For that case the `agent` parameter has a further form, `agent_with_overrides`. It replaces those settings for the session being created, and the change applies to that session only.